# The On-Call Kit: Purpose and Design

The On-Call Kit, published in the GitHub repository anthropics/oncall-kit under the Apache-2.0 license (copyright 2026 Anthropic PBC), places Claude in a team's Slack incident channel. The kit's loop has four beats. An alert fires. Claude investigates and posts a first-pass diagnosis in which every claim carries a link to its evidence. A human decides what to do. Claude then watches the fix land and writes down what was learned. The README carries a warning for adopters: "Reference implementation. Not maintained and not accepting contributions."

The kit sits behind the blog post at claude.com/blog/ai-ci-cd-on-call, which describes building a CI on-call with Claude. It consists of playbooks, templates and a guided setup. Its basic unit is the *skill*, a markdown instruction file that tells Claude how to do one job, such as triaging an alert or writing a handoff. Teams review and change skills the way they review and change code.

Skills never name a vendor. They refer to *capabilities*: the metrics source, the log store, the pager, the code host. A single generated file, `STACK.md`, maps each capability to the tool that the channel actually has connected, and each line in that map is called a *capability binding*, for example "metrics" to "Grafana". A team that replaces Datadog with Grafana, or PagerDuty with Opsgenie, leaves every skill unchanged.

Authority, unlike tooling, cannot be swapped. The kit's `CLAUDE.md` sets a division of labor described as fixed and non-negotiable: Claude gathers evidence, proposes, verifies and communicates, and humans decide what to mitigate and when. A human, or gated automation, deploys the fix. Opening incident records and closing incidents are always human actions.